**Avoiding a repeat confirmation when rejoining a Managed Agents session**

Approving a tool call in Claude Managed Agents (beta) does not change the `ask` value in that call's `evaluated_permission`. A client returning to a paused session therefore can't treat `ask` as proof that approval is missing; it checks whether the session's events already hold its `user.tool_confirmation`. To learn which calls need answers, it reads the most recent `session.status_idle` event and takes the IDs in `stop_reason.event_ids`, which may not be the full set if the session has async tools.